Claude Haiku 4.5 and all earlier Haiku models belong to the group on which the Claude API strips previous thinking blocks automatically. Opus models before Claude Opus 4.5 and Sonnet models before Claude Sonnet 4.6 are in it too. When thinking blocks from earlier assistant turns are passed back to one of these models, the API removes them from the conversation history, which preserves token capacity for conversation content. Developers do not need to do the removal themselves.